**Using another search provider in Claude Code**

Suppose you want Claude Code to search the web through a provider other than Anthropic's web search backend, which the built-in WebSearch tool uses. The supported route is to supply a search tool from outside. Claude Code gains custom tools by connecting to MCP servers, so the step to take is adding an MCP server that exposes search as one of its tools.